**Remembering listeners so they can be removed in the Zoom Video SDK for Web**

Removing a listener in the Zoom Video SDK for Web is done with `client.off(event, handler)`, which takes the handler function as well as the event name. The Zoom plugin's example therefore records each handler at registration time, in a `Map` whose keys are event names. Later it loops over that map, unregisters every entry and empties it. In the `ZoomEventHandler` class, the recording happens in the `on(event, handler)` helper and the teardown happens in `destroy()`.

```javascript
// in the constructor
this.handlers = new Map();

// in on(event, handler)
this.client.on(event, handler);
this.handlers.set(event, handler);

// in destroy()
this.handlers.forEach((handler, event) => {
  this.client.off(event, handler);
});
this.handlers.clear();
```